**Troubleshooting: A Managed Agents Webhook Endpoint Was Disabled**

*Symptom:* an endpoint that receives Claude Managed Agents webhooks (Anthropic's HTTPS notifications of resource state changes) has stopped getting deliveries.

*First check:* read the endpoint's `disabled_reason`. Three conditions turn an endpoint off automatically, and each writes its own text.

**`auto-disabled: endpoint URL returned a redirect (3xx)`**
The server answered with a `3xx` status. Delivery does not follow redirects under any circumstances, and the very first such response disables the endpoint. Make the registered URL answer directly.

**`auto-disabled: endpoint URL resolved to an invalid address`**
When the connection was made, the hostname resolved to a non-public IP. This also takes effect immediately. Confirm that the hostname resolves to a public address.

**`auto-disabled after sustained delivery failures`**
Deliveries failed continuously over a sustained period. What counts is how long the failure lasted, not how many deliveries failed. Any one `2xx` response resets the window, which means a single flaky event cannot be the cause.

*Why no retry appeared:* ordinary failures get up to three attempts per endpoint per event, spaced by jittered exponential backoff of 5 to 120 seconds. A response that triggers auto-disable is excluded from retries.

*Recovery:* fix the cause, then reverse the disable in the Console, where webhook endpoints are managed under Manage -> Webhooks. All three cases are reversible. Events emitted during the disabled period are not replayed, so list or fetch the affected resources to bring the application's state up to date.